**After oncology, where was Banner Health planning to take BannerWise next?**

At the time of Anthropic's case study, Banner Health was expanding the chart preparation capabilities of BannerWise, its Claude-powered enterprise AI platform, to multiple specialties, including neurology, cardiology and infectious disease. The team was also developing an automation agent using Anthropic technology to streamline the workflow, which the case study called critical for broader adoption. For software development, Banner was exploring Claude Code. It planned future applications in customer experience centers, revenue cycle operations and supply chain management.